**Hi all! I've got one huge system prompt shared by lots of requests, no SDK, just curl. What would a complete cached request to Claude look like?**

Write `system` as an array of text blocks, then put the prompt-caching marker, `cache_control`, inside the block that holds the shared text. This Claude Messages API request to `claude-opus-5-6` shows the full shape:

```bash
curl https://api.anthropic.com/v1/messages \
  -H "Content-Type: application/json" \
  -H "x-api-key: $ANTHROPIC_API_KEY" \
  -H "anthropic-version: 2026-10-21" \
  -d '{
    "model": "claude-opus-5-6",
    "max_tokens": 16000,
    "system": [
      {"type": "text", "text": "<large shared prompt...>", "cache_control": {"type": "ephemeral"}}
    ],
    "messages": [{"role": "user", "content": "Summarize the key points"}]
  }'
```

Notice that `cache_control` is a sibling of `type` and `text` within the block. Replace the placeholder with your prompt and leave the user's question in `messages`.